**Shouldn't a federation rule that's gone return 404? I'm seeing 401 from the Claude token exchange.**

A `401` is the expected result. Workload Identity Federation folds three situations into a single `401 authentication_error`: the `federation_rule_id` doesn't exist, the rule has been archived, or your JWT isn't authorized for that rule. Anthropic uses one error for all three to prevent enumeration, meaning a caller can't discover valid rule IDs by comparing responses. Since the reply from `POST /v1/oauth/token` can't separate the cases, sort them out in the Claude Console. Confirm there that the `fdrl_...` ID you send is the right one and that the rule has not been archived.